**Profile first, app second**

A county IT technician is preparing two hundred new laptops. In her pilot, several clerks opened Claude Desktop and signed in to claude.ai, which is where a fresh install connects, instead of the agency's service.

For a fleet rollout to Claude for Government, she should push the configuration profile (the settings her device management system delivers to the app) before the app itself, wherever possible. A clerk whose laptop already has the profile lands directly on the Claude for Government sign-in screen at first launch, with no opportunity to sign in to claude.ai by mistake.

Claude Desktop reads managed configuration at launch. If she changes the profile on a laptop where the app is already running, the clerk has to quit it fully, including from the menu bar or system tray, and then reopen it.